`https://platform.claude.com/install/ant.sh` is the install script for `ant`, Anthropic's CLI, which is used to sign in when developing with Claude Managed Agents (beta). Fetch and run it with curl on macOS, Linux or WSL (Windows Subsystem for Linux):

```bash
curl -fsSL https://platform.claude.com/install/ant.sh | sh
```

On macOS, Homebrew is a second option:

```bash
brew install anthropics/tap/ant
```